Getting an animation to play behind a chat in Claude Desktop's Code tab takes a selection and a pasted command. Each background in the gallery has its own command, so a person chooses the one they like and pastes that command to set it moving behind the conversation. The plugin that works this way is Backdrop, a Claude marketplace plugin from BasaltLabs.